During development of a podcast show-notes generator, the team connected their own company as a pretend customer and ran smoke tests against it. Those tests passed while the app's status was **Testing**. Now that the status has changed, they return `403 linked_billing_required`, although each request still asks to bill a user profile.

Linked billing, in beta as part of Claude Platform OAuth, charges Claude API requests to the Claude organization connected to one of the app's user profiles. The `linked_billing_required` error tells the team that Anthropic has limited their organization to billing customers, so it can't pay for requests itself.

The cause here is that the test profile is linked to the organization that owns the OAuth app. Such a link works only while the app's status is **Testing**. The team needs to bill a customer's profile instead.